`count(after) - count(before)` gives the change in a file's Claude token count caused by an edit. In this Anthropic Python SDK script, `before` is the committed `CLAUDE.md` fetched with `git show`, and `after` is the working copy. Each goes through the stateless `count_tokens` endpoint separately, against the model ID used for inference.

```python
from anthropic import Anthropic
import subprocess

client = Anthropic()
def count(text: str) -> int:
    return client.messages.count_tokens(
        model="claude-opus-5-6",
        messages=[{"role": "user", "content": text}],
    ).input_tokens

before = subprocess.check_output(["git", "show", "HEAD:CLAUDE.md"], text=True)
after = open("CLAUDE.md").read()
print(count(after) - count(before))
```